Kwame follows auto suppliers. He skims the speaker lineup for a big sector gathering without much thought, and every month he retypes the same sales-report entry into his schedule. He suspects he is underusing the first and wasting time on the second.

Two notes in the catalyst-calendar skill, from the equity-research plugin in Anthropic's anthropics/financial-services repository, address these habits. The skill calls conference attendance lists valuable because they show which companies are presenting and which are "conspicuously absent", so Kwame should read the lineup for missing names as well as listed ones. It also points out that some catalysts, meaning events that could move a stock, are recurring, with monthly industry data as its example. For those, the instruction is to build a template and auto-populate it, which removes the monthly retyping.